# The Bundle plugins endpoints in the Claude Tag API

Claude Tag Bundles give Claude tools in the Slack channels and workspaces that they are attached to. One thing a Bundle can carry is a list of plugins, which bring components such as skills, hooks and MCP servers into Claude's sessions. The Claude Tag API, a beta (header `experimental-claude-tag-2026-10-21`) open only to Claude Enterprise organizations, exposes that list through the Bundle plugins endpoints. The API reference files them under `beta/organization/claude_tag/bundles/plugins`, and they do two jobs: get a Bundle's plugins and update them. Uploading a plugin or changing its contents belongs to the separate Plugins API.

In the Python SDK, the get operation is `retrieve`, and it takes the Bundle's `capp_` ID:

```python
import anthropic

client = anthropic.Anthropic()

result = client.beta.organization.claude_tag.bundles.plugins.retrieve(
    "capp_011CZkZjLP1cWxj5EtMmdgbq"
)

for plugin_id in result.plugin_ids:
    print(plugin_id)
```

The second operation, `update`, accepts a `plugin_ids` list and replaces the Bundle's whole list with it, so any plugin left out is removed.

An update is not accepted unconditionally. The Claude Tag Bundle rules and limits settle three matters: which plugins are eligible to be added, what rules apply to entries in the plugin list, and what limits a Bundle is held to. When a plugin fails the conditions for adding plugins, the API refuses it. A developer who wonders whether a given `plugin_` ID can go into a Bundle looks to those rules for the answer.

Changing a Bundle's plugins also leaves a record. The change produces an event in the Claude Tag Activity Feed, and the Claude Tag Activity Feed events reference identifies which event that is.